When a brand writes an error message and then a LinkedIn post, one thing should hold steady and another should change. What holds steady is the brand voice. What changes with the context is the emotional inflection laid over that voice, which is called tone. This distinction between a consistent voice and an adaptable tone belongs to the brand-review skill (`/brand-review`) in the Marketing plugin of Anthropic's knowledge-work-plugins repository.